A script that loads new cost codes into Claude Enterprise can append them to an existing tag's list, read back which tags exist, and assign values to projects. It cannot create the tag itself, archive old values, or create the projects, so tags and projects must already exist; Owners create tags with "Create tag." The script does this through the beta Admin API, using a key granted the `read:project_tags` and `write:project_tags` scopes.